**I'd love our internal connector to show our logo in Claude Desktop on 3P. What format does the image need?**

Set `icon` on the connector's `managedMcpServers` entry to a PNG or JPEG image encoded as a base64 data: URI, no longer than 4,096 characters. A PNG of 48 by 48 pixels or smaller works well.

```json
"icon": "data:image/png;base64,<base64 image data>"
```

Keep each image small even when it fits under that cap. Windows Group Policy stores the entire `managedMcpServers` list in a single value of at most 65,535 characters, and the icons share that space with everything else in the list.